To define a subagent in code with the TypeScript Agent SDK (`@anthropic-ai/claude-agent-sdk`), you need to supply two things: a plain-language statement of when the agent should be used, and the system prompt it runs under. The first goes in `description` and the second in `prompt`. Nothing else is mandatory. The object that carries both fields has the type `AgentDefinition`.

```typescript
const docsWriter: AgentDefinition = {
  description: "Use when documentation needs updating",
  prompt: "You write clear technical documentation."
};
```